# Modeling a Simple Claude Text Stream as a Sequence of States

Programs that read the Claude API's stream over raw HTTP, without an SDK, can treat it as a walk through a few states. The input is Server-Sent Events (SSE): pairs of an `event:` line and a `data:` line. Since the `type` inside the JSON equals the event name, either one can drive the transitions.

For a simple reply with one text block, the states are these:

| State | Event that enters it |
| --- | --- |
| Message open | `message_start` |
| Block open | `content_block_start` |
| Receiving text | `content_block_delta` |
| Block closed | `content_block_stop` |
| Message updated | `message_delta` |
| Finished | `message_stop` |

The three block events are enclosed by `message_start` on one side and `message_delta` on the other. `message_delta` arrives once `content_block_stop` has passed, and `message_stop` is the last event of all.

Per-block state is best keyed by `index`, a field present on the start, delta and stop events of a content block. With a single text block its value is `0`. The closing event, `{"type":"content_block_stop","index":0}`, has only those two fields, so the text must already have been gathered from the deltas.

The model also exposes interruptions. A stream may break off early and leave the program holding incomplete content, a case the code has to handle. Below, `events` stands for the parsed `data:` payloads and `markPartial` for the application's own handling:

```typescript
const textByIndex = new Map<number, string>();
let finished = false;

for await (const data of events) {
  if (data.type === "content_block_delta" && data.delta.type === "text_delta") {
    textByIndex.set(data.index, (textByIndex.get(data.index) ?? "") + data.delta.text);
  } else if (data.type === "message_stop") {
    finished = true;
  }
}

if (!finished) markPartial(textByIndex);
```